**I tagged one of my Claude API environments with a metadata key I don't need anymore. How do I get rid of it?**

Send that key in an update with its value set to null or to an empty string. In the Claude API's beta Update Environment method (`POST /v1/environments/{environment_id}`), `metadata` is an optional map of user-provided key-value pairs, and either of those two values deletes the key. To remove a key called `team`, for instance:

```json
{
  "metadata": {
    "team": null
  }
}
```

Setting `"team": ""` deletes it too. An empty string therefore acts differently here than in the `description` field of the same method, where an empty string is stored as an empty string.